**The Code Review Plugin: Parallel Reviewers and Confidence Scoring**

Code Review is a plugin listed in the Claude marketplace on claude.com. It automates the review of pull requests, the proposed code changes that developers submit on GitHub. Its design rests on two ideas: the work is split among several specialized agents that run in parallel, and every finding those agents produce receives a confidence score. The marketplace listing showed 438,525 installs.

Five independent reviewers examine the same set of changes, each from its own angle:

1. **CLAUDE.md compliance checking**, which tests whether the changes comply with the CLAUDE.md file.
2. **Bug detection**, which looks for defects in the changes.
3. **Git history context analysis**, which draws on the repository's history for context.
4. **Previous PR comment review**, which considers comments left on pull requests earlier.
5. **Code comment verification**, which checks the comments written in the code.

A finding from one of these reviewers does not reach the pull request automatically. The plugin first rates it on a confidence scale that runs from 0 to 100. Only high-confidence issues are posted as comments, and the default threshold is 80. A potential issue that scores below the threshold is left out of the posted feedback.

According to the marketplace listing, this filter works by "dramatically reducing false positives and review noise." A false positive here is a reported problem that turns out not to be a problem. The reduction is the listing's own claim about the plugin.